Control over when the next page is requested comes from manual pagination in the Anthropic TypeScript SDK. Awaiting a Claude API list call returns just one page, whose items you read from its `data` property. Declare the variable with `let`, since each step replaces it. The loop continues while `hasNextPage()` says there is more, and `getNextPage()` fetches the following page.

```typescript
const client = new Anthropic();

let page = await client.messages.batches.list({ limit: 20 });
const batches = [...page.data];

while (page.hasNextPage()) {
  page = await page.getNextPage();
  batches.push(...page.data);
}
```